Three people at a meetup compare problems with Model Context Protocol (MCP) servers. One writes an editor plugin whose setup screen asks for too much typing. Another curates a public directory of servers by hand. The third has a settings page that loads slowly because it contacts every listed server just to show its details.

MCP Server Cards, structured metadata documents that describe a server without requiring a connection, suit all three. SEP-2127, the proposal created on 2026-01-21, lists the matching use cases. With autoconfiguration, IDE extensions can configure themselves when pointed at a domain, eliminating manual setup. With automated discovery, clients and registries can crawl domains to find available servers, enabling ecosystem-wide server indexes. With reduced latency, an application displays server information and metadata from the card without opening each advertised endpoint.